**Session, version and settings requirements for file transfers**

File transfers to connectors, the beta Claude Code feature that sends a file from your computer to a claude.ai connector, need an interactive local session that you start in the terminal or VS Code, running Claude Code v2.1.333 or later. Three settings matter too: feature-flag fetching must be on, Code Mode must be off, and `ANTHROPIC_BASE_URL` must not have a custom value.